**Task budgets on the Claude API**

A task budget is the Claude API's limit on a whole agent loop's tokens: one allowance shared by every request in the loop. It counts thinking, tool calls, tool results and text. The budget is not deterministically enforced. It acts as a signal, so the model paces its work to whatever remains, and a budget set too tight can make the model stop early or skip steps.